**The connectors page and the Connectors Directory**

The connectors page and the Connectors Directory are the two places where a user browses and adds remote connectors for Claude. A remote connector links Claude to a tool through the web, and after it is added it works on web, mobile, Cowork, Claude Desktop and Claude Code. Desktop extensions are installed elsewhere, in the Settings of the Claude Desktop app.